**Which cases in my Claude app's eval are pulling their weight? About half seem to give the same result every time.**

Those are the ones to cut. A case that always passes or always fails tells you nothing from one iteration round to the next. To find the *discriminating* cases, rank the cases from your pilot run by signal:

- **Cross-rep score variance:** how much a case's score shifts across repeated runs.
- **Distance from the median:** how far its score sits from the median.
- **Judge disagreement:** how much the judge's verdicts on it conflict.

Keep the top K from that ranking for the iteration rounds. The full set isn't discarded: run it once on the baseline and once on the winner at the end to confirm the result.